**Which Mailtrap tools send mail and edit templates**

Managing email templates through the Mailtrap plugin for Claude involves four operations, and each has its own tool on the plugin's Model Context Protocol (MCP) server. Creating a template uses `create-template`, changing one uses `update-template`, removing one uses `delete-template`, and listing them uses `list-templates`. Sending an email is a separate job, and the Mailtrap server's tool for it is `send-email`.